Deciding which data an AI may see, and how the collaboration will run, should happen before any work is handed over. A scientist who plans this first ends up with personal rules for sharing and a view of the different ways to collaborate with AI. Claude Academy teaches this step in AI Fluency for Scientists (beta), under the heading "Lay the groundwork".